Kofi teaches over Zoom and writes some JavaScript. He wants a small server that prints who said what during each class.

The zoom-rtms skill in the partner-built Zoom plugin (anthropics/knowledge-work-plugins on GitHub) gives an SDK quick start for Zoom Realtime Media Streams (RTMS). It listens for start webhooks, creates a client, registers handlers and joins:

```javascript
import rtms from "@zoom/rtms";

const RTMS_EVENTS = ["meeting.rtms_started", "webinar.rtms_started", "session.rtms_started"];

rtms.onWebhookEvent(({ event, payload }) => {
  if (!RTMS_EVENTS.includes(event)) return;

  const client = new rtms.Client();

  client.onAudioData((data, timestamp, metadata) => {
    console.log(`Audio from ${metadata.userName}: ${data.length} bytes`);
  });

  client.onTranscriptData((data, timestamp, metadata) => {
    const text = data.toString('utf8');
    console.log(`${metadata.userName}: ${text}`);
  });

  client.onJoinConfirm((reason) => {
    console.log(`Joined session: ${reason}`);
  });

  client.join(payload);
});
```

The `onTranscriptData` handler prints each speaker's name and words. Kofi writes no socket code, because the SDK handles all WebSocket connections automatically. It also accepts both `meeting_uuid` (meetings and webinars) and `session_id` (Video SDK) transparently.